**Q: I heard artifacts can be installed like apps in Claude Desktop and even ask to send notifications. Does the Compliance API show when admins change that?**

Yes, and it treats those as two separate organization settings. Both are reported in the `updates` array of a `ClaudeOrganizationSettingsUpdated` activity from `GET /v1/compliance/activities`.

The entry `artifact_install_as_app_enabled` tracks the setting that lets members install artifacts as apps in Claude Desktop. The `ArtifactAppPermissionsEnabled` entry, whose `type` is `artifact_app_permissions_enabled`, tracks the setting that lets installed artifact apps ask members for desktop features, such as notifications and keyboard shortcuts. The first concerns installation, while the second concerns what an installed app may request. Each entry has `previous_value` and `current_value`, optional booleans that may be null.